**A custom compaction prompt stands alone**

A developer may add one line of guidance to compaction on the Claude API and expect the default summarization prompt to keep applying underneath it. That expectation is wrong: once custom text is provided, the default prompt is no longer used at all. Whatever framing the summary needs, such as its purpose, the state and next steps to record, and the `<summary></summary>` wrapper, has to be written into the custom text. The setting with this replace-not-supplement behavior is the `instructions` parameter of the `compact_20260112` edit.